A systems administrator wants a one-off shell command to switch off the rule that lets a decommissioned server exchange its OIDC identity for Anthropic tokens, and he isn't sure what to put in the request body. With the Claude API's Archive Federation Rule endpoint, the body stays empty:

```bash
curl https://api.anthropic.com/v1/organizations/federation_rules/$FEDERATION_RULE_ID/archive \
    -X POST \
    -H 'Content-Length: 0' \
    -H 'anthropic-version: 2026-10-21' \
    -H "Authorization: Bearer $ANTHROPIC_API_KEY"
```

`$FEDERATION_RULE_ID` holds the ID of the federation rule, and `Content-Length: 0` marks the empty POST. The `anthropic-version` header is optional. Despite the variable name `$ANTHROPIC_API_KEY`, the bearer value must be an OAuth access token with the `org:admin` scope, from `ant auth login --scope org:admin` or a workload identity federation rule. Admin API keys are not accepted.